**Q: We've tested our workflows on Opus 5 and Sonnet 5 and want everyone to stay on those two in Claude Code, even as newer releases come out. What should I deploy?**

Put both keys in `managed-settings.json`:

```json
{
  "availableModels": ["claude-opus-5", "claude-sonnet-5"],
  "availableModelsMatch": "exact"
}
```

`availableModels` lists the models users can select, and `"exact"` makes each model ID permit only the version it names. The result allows Opus 5 and Sonnet 5 and no later release of either. Without the second line, the default `"prefix"` matching would let `"claude-opus-5"` permit Opus 5.5 too.

`availableModelsMatch` needs Claude Code v2.1.283 or later. It has to be in managed settings, because Claude Code ignores it with a warning in user, project and local settings and in `--settings`.